An amateur astronomer writing an observing-log app in Rust has been assembling HTTP requests to Claude by hand and picking the answer out of raw JSON. He wants one question in and one string out.

The official Anthropic Rust SDK (the `anthropic` crate, in beta and async only) does that for the Claude API in a short program:

```rust
use anthropic::Client;
use anthropic::types::messages::{MessageCreateParams, MessageParam};

#[tokio::main]
async fn main() -> anthropic::Result<()> {
    let client = Client::from_env()?;

    let params = MessageCreateParams::new(
        "claude-opus-5-6",
        [MessageParam::user("Which planet has the most visible rings?")],
        16000, // max_tokens
    );
    let message = client.messages().create(&params).await?;
    println!("{}", message.text());
    Ok(())
}
```

`MessageCreateParams::new` takes three arguments in a fixed order: first the model, then the messages, and last `max_tokens`. `client.messages().create(&params)` sends the request, and `message.text()` gives the reply's text. Returning `anthropic::Result<()>` from `main` lets `?` pass SDK errors up.